`user_message_uuid` and `user_message_uuids` are optional fields of `SDKPartialAssistantMessage`, the stream event type of the TypeScript Agent SDK that is emitted when `includePartialMessages` is true. Claude Code can set them on the first non-ping stream event of a turn, and can set them again when the message that the turn is answering changes. If the turn continues one that a restart interrupted, the events holding these two fields also hold `resume_reason`.

```typescript
// Optional fields of SDKPartialAssistantMessage
user_message_uuid?: string;
user_message_uuids?: string[];
resume_reason?: string;
```